**Q: An MCP server sent me to my browser mid-task, and Claude Code is sitting on an "I'm done, continue" option. Is waiting there intended?**

Yes. Claude Code 2.1.288 changed URL prompts from MCP servers that can't report when you're done. For those servers, the tool call waits for "I'm done, continue" before it continues, so that you can finish in the browser first.

A related addition in 2.1.288 covers authorization. When an MCP server asks for more OAuth scope during a tool call, Claude Code now shows a re-authenticate prompt.